**I've heard Claude should pull quotes out of a document before analyzing it. What does that prompt look like in practice?**

Wrap the document in XML tags and give Claude two numbered steps, extraction and then analysis. This version reviews a policy document, with `{{POLICY}}` standing in for its text:

```text
Review this policy for its rules on product returns.
<policy>
{{POLICY}}
</policy>

1. Extract exact quotes from the policy that are most relevant to product returns. If you can't find relevant quotes, state "No relevant quotes found."

2. Use the quotes to analyze these policy sections, referencing the quotes by number. Only base your analysis on the extracted quotes.
```

Step one includes a fallback statement for the case where nothing is relevant. Step two ties the analysis to numbered quotes and limits it to them. Quote extraction is recommended for documents over 20k tokens, where it grounds responses in the actual text and reduces hallucinations.